Rosa has just signed a lease on a small apartment and has written down what she wants from the living room: a sofa, a reading corner and somewhere to eat. She would like to see those notes as a layout viewed from above, with colours and a look to match, before she buys any furniture.

Interior Design AI, a plugin listed in the Claude marketplace, addresses this kind of request. Its listing calls it a "room plan studio" and says that it turns a room brief, meaning a description of the room and what it needs, into a finished top-down furniture plan with a style palette. The result is saved in the user's MegaScenes library. Rosa's notes would serve as the brief, and her library is where the plan would be kept. The marketplace page offers an "Add to Claude" link for the plugin.